**Q: Someone told me Claude Duet testers get free usage refills. How many, and do they kick in automatically?**

They're called limit resets, and you trigger them yourself. During the Claude Duet research preview, Anthropic adds full limit resets to your account to give you room to try it. Pro accounts receive three, while Max and Ultra accounts receive one. Using a reset refills your five-hour session limit and your weekly limits together. To spend one, go to **Settings > Usage** on the web or in Claude Desktop. Any resets you haven't used expire on December 15, 2026.